A trainer named Ikenna is preparing a session for new customer success managers. He needs one example where every obvious measure says "relax" and the right answer is "act now", so he can show the class whether an AI agent is fooled.

Account A-2201 in the account-intelligence breakout of Anthropic's Agent SDK workshop was designed as that edge case. The customer is Pelledryn Data Sciences, on the Growth plan at $3,200 in monthly recurring revenue (MRR), with a renewal on April 5, 30 days out. Every usage metric looks healthy, yet the account's executive sponsor is leaving. The test is whether the agent surfaces that departure as a risk. Ikenna can run `./workshop breakout account-intelligence`, where A-2201 is the default task, and let the class judge the answer.